Several Claude 4 generation models already power a translation agency's internal tools, and a developer there wants one of them to operate a desktop glossary editor with no API. She needs to know which of them qualify before picking one.

Screen, mouse and keyboard control on Claude Platform comes from the computer use tool. Six Claude 4 generation models are listed as supporting it:

- `claude-opus-4-8`
- `claude-opus-4-7`
- `claude-opus-4-6`
- `claude-opus-4-5-20251101`
- `claude-sonnet-4-6`
- `claude-haiku-4-5-20251001`

The listing doesn't mean that they all take the same tool version. Claude Opus 4.7, Claude Opus 4.6, Claude Sonnet 4.6 and Claude Opus 4.5 support computer use only through `computer_20251124`, which requires a beta header, and can't use the `computer_toolset_20260801` toolset. After choosing a model ID from the list, she should confirm which version it accepts before writing the `tools` entry.